**New work can begin on an SSH host while nobody is at the device**

A Claude Code engine may start again on an SSH host although no person typed anything, provided Claude Desktop is connected. One trigger is a message from a non-human origin, for instance another session; another is a message still queued, which is sent when the app next launches or reconnects. These are called automatic messages and waiting messages. Where a Linux host has an unattended time limit (Claude Desktop 6.6395.0 or later), the resulting work stops too after another full period with no connection.